**Which setting makes Claude's output shorter? I can't tell whether I should touch the prompt, effort or `max_tokens`.**

It depends on which output is too long, because the Claude API has two kinds. The visible response, the text your application receives as the answer, is shortened through the prompt: state the exact shape you want, and include an example if you can.

```text
Reply with a single line in this form:
Verdict: approve | Reason: tests cover the change
```

Reasoning, the model's thinking, is shortened with the effort parameter (`output_config.effort`, on models that expose it), which trades capability for cost and should be tested on your evaluation. `max_tokens` is the wrong tool for reasoning: the model can't see it, and reaching it simply cuts the response off.